Deals, investors and funds each have tools named for them in PitchBook's toolset for Claude. On the deal side are `pitchbook_get_deal_participants` and `pitchbook_get_deal_cap_table`. Investors are the subject of `pitchbook_get_investor_funds` and `pitchbook_get_investor_investments`. The fund tools are `pitchbook_get_fund_lp_commitments`, in which LP is short for limited partner, and `pitchbook_get_fund_portfolio_holdings`. The Claude marketplace listing that names these six among its 23 tools is PitchBook Premium.